**Fallback after Claude Code can't use the console's gateway**

Two outcomes are possible once Claude Code in the terminal finds the Enterprise Admin Console's gateway or base URL unusable. With no provider configured anywhere on the computer, it refuses to start, and no prompts go to the Anthropic API under the developer's personal login or key. With a provider configured, the session runs on that provider and the computer's credentials, which may be the developer's Claude login or API key. That remains possible even where the computer points `ANTHROPIC_BASE_URL` at the gateway.